Keeping Claude out of a particular application during computer use in Claude Cowork or Claude Code is done by adding it to the app blocklist, after which Claude's requests for it are denied automatically. Investment and trading platforms and cryptocurrency apps are among the sensitive apps that start out blocked. Before Claude interacts with an application, a prompt appears that needs the user's approval, a safeguard called per-app permissions. Computer use lets Claude click and type in apps and is in beta in Claude Desktop (macOS, Windows) on Pro, Max, and Ultra plans.